**Exit code 2 in Claude Code `PreToolUse` hooks**

Exit code 2 is a way for a Claude Code `PreToolUse` hook, a handler that runs before a tool call, to block that call. Claude Code routes such a block the same way as a `permissionDecision` of `"deny"`. Whatever message the hook wrote to stderr is what Claude sees as the reason for the denial.